A developer who is about to build an automated interviewer wants to hear from an engineer who has already done it. His two questions are whether the model follows technical subject matter and how hard it is to get the behavior he wants.

Aruj Mahajan, Lead Engineer at the recruiting company micro1, addressed both in Anthropic's case study on micro1, which uses Claude for AI-powered technical interviews. On comprehension, he said, "Claude stands out for its general intelligence and ability to truly understand technical queries." On setup, he credited the written guidance: "The documentation is very well presented, and the prompting guidelines helped us get exactly what we wanted." His remarks support two of the three reasons micro1 gave for selecting Claude after evaluating multiple AI models, namely superior technical understanding and a straightforward implementation process.